A `whsec_` secret is issued for a Claude Managed Agents webhook endpoint at creation. It is 32 bytes, and the Console shows it once, so store it at that moment. Put the value in the `ANTHROPIC_WEBHOOK_SIGNING_KEY` environment variable, where the beta SDK method `client.beta.webhooks.unwrap()` reads it to verify deliveries. The Python client needs no secret argument:

```python
import anthropic

client = anthropic.Anthropic()  # reads ANTHROPIC_WEBHOOK_SIGNING_KEY from env
```